Ravi is sizing a small VM for his team's agent traffic and has left `/tmp` on a tiny partition shared with other jobs. The machine will also run a script that inspects large uploads.

That script is a request hook for Claude Code's self-hosted Agent Proxy, the `request` executable that can block or answer requests. With a hook in place, request bodies and the hook's output pass through files in the proxy's temporary folder, `TMPDIR`, which is `/tmp` by default. Put that folder on a disk you trust. Give it room for `SELF_HOSTED_AGENT_PROXY_HOOK_MAX_PROCESSES` bodies at the hook's body limit, plus the hook's output. The first variable caps how many hook runs happen at once, and the body limit is `SELF_HOSTED_AGENT_PROXY_HOOK_MAX_BODY_BYTES`, so Ravi multiplies the two and adds space for output.